**Same ID field for approvals and tool output?**

*I put `tool_use_id` in both of my reply events on Claude Managed Agents (beta, Python SDK). Correct?*

Only for one of them. An approval decision, `user.tool_confirmation`, names the call in `tool_use_id` and carries `result`, either `"allow"` or `"deny"`. A custom tool's output, `user.custom_tool_result`, names it in `custom_tool_use_id` and carries `content` and `is_error`. The value is the same in both: the `id` of the tool-use event itself, `call.id` below.

```python
sessions = AsyncAnthropic(max_retries=10).beta.sessions

decision = {"type": "user.tool_confirmation",
            "tool_use_id": call.id, "result": "allow"}

output = {"type": "user.custom_tool_result",
          "custom_tool_use_id": call.id,
          "content": [{"type": "text", "text": "3 rows updated"}],
          "is_error": False}
```

Either one goes out with `await sessions.events.send(session.id, events=[event])`. Permission policies on custom tools need `anthropic` 2.19.0 or later.